How does an assertion callback verify that a request comes from your self-hosted Claude Managed Agents server? The callback is the HTTP endpoint that returns the signed statement which the `oauth_exchange` supplier trades for a short-lived model gateway token. The server can authenticate to it with a client certificate, the `mtls` type, which takes `cert_file: /etc/callback/client.pem` and `key_file: /etc/callback/client.key`. It can also use a bearer token kept in a file, the `bearer_file` type. The choice goes in `inference.credentials.assertion.auth`:

```yaml
inference:
  credentials:
    supplier: oauth_exchange
    assertion:
      url: "https://app.example.com/assertion"
      auth: { type: bearer_file, token_file: /etc/callback/token }
```